Owner-level access is what a person needs in a Claude Enterprise organization to put the main rollout choices into effect, as those choices are settings that apply to the whole organization. The settings in question are the five rollout decisions: Structure & Identity, Access, Governance, Spend, and Visibility. They are covered in Claude Academy's "Deploying Claude Enterprise with Confidence," which can be completed whether or not the learner is an Owner.